In a pull request for a youth soccer league's scheduler, the first call asks Claude Opus 5.6 for the season's fixtures as an Excel workbook and is fully configured. The follow-up call, "swap the two Saturday games", passes only `messages`, because the author assumed the setup carries over.

Agent Skills on the Messages API require two parameters on each request. A skill is a bundle of instructions and files for one type of task. `container` holds a `skills` list that picks which of them are available inside the execution container. `tools` holds the code execution tool, because running code in that container is how a skill does its work. A shared Python dict keeps the pair together:

```python
SKILL_ARGS = dict(
    container={"skills": [{"type": "anthropic", "skill_id": "xlsx", "version": "latest"}]},
    tools=[{"type": "code_execution_20260521", "name": "code_execution"}],
)
response = client.messages.create(
    model="claude-opus-5-6", max_tokens=16000, messages=messages, **SKILL_ARGS,
)
```

No beta header is involved.